**`client.files.upload`, `list` and `delete` (Anthropic TypeScript SDK)**

`client.files.upload` sends POST /v1/files in the Anthropic TypeScript SDK and returns `FileMetadata`. `client.files.list` sends GET to that same path and returns a `FileMetadataPageCursor`. `client.files.delete` is the only one of the three that takes a file ID as its first argument; it sends DELETE /v1/files/{file_id} and returns a `DeletedFile`.

```ts
client.files.upload({ ...params })         // -> FileMetadata
client.files.list({ ...params })           // -> FileMetadataPageCursor
client.files.delete(fileID, { ...params }) // -> DeletedFile
```